# Decision guide: controlling MCP servers in Claude Code

Claude Code has several settings keys that decide which MCP (Model Context Protocol) servers are available. Start from the goal. "Managed" below means the settings your organization deploys.

**You want an allowlist of servers that users can add.** Use `allowedMcpServers`. It can go in any settings file: user, project, local or managed.

**You want the organization's allowlist to be the only one in force.** Put the list in managed settings and add `allowManagedMcpServersOnly`, a managed-only key that makes the managed MCP allowlist the only one that applies.

**You deploy a `managed-mcp.json` file and want certain other servers next to it.** There are two managed-only keys, each covering a different source:

- For the claude.ai connectors that Claude Code fetches itself, set `allowAllClaudeAiMcps`, which loads them alongside the deployed file.
- For the built-in Claude in Chrome server, set `allowClaudeInChromeWithManagedMcp`, which lets it run alongside the deployed file.

**You have the `disableSideloadFlags` setting on, and an app needs to hand Claude Code a server.** Xcode is one such app. The managed-only `allowedMcpConfigFlagServers` lets the app pass an MCP server to Claude Code while `disableSideloadFlags` stays on.

Of these five MCP keys, `allowedMcpServers` is the single one that an individual developer can place in `~/.claude/settings.json`, `.claude/settings.json` or `.claude/settings.local.json`. A request involving any of the other four goes to the people who deploy managed settings.